Only the host and panelists can initially use a Zoom App in a webinar, and the roles it sees there are `'host'`, `'panelist'` and `'attendee'`, returned by `getUserContext()`. Sample code in the partner-built Zoom plugin (Anthropic's knowledge-work-plugins repository) checks for an attendee and reserves a branch with limited functionality for that case. This webinar surface resembles the in-meeting sidebar context, `inMeeting`, and the Zoom Apps SDK reports it with the running context value `inWebinar`.

```javascript
const user = await zoomSdk.getUserContext();
if (user.role === 'attendee') {
  // Limited functionality for attendees
}
```